Years of print-shop orders have passed through a routing script that gives Claude Opus 4.1 a function for assigning jobs to presses. The developer now wants to make that call mandatory and expects a sizable jump in fixed tokens.

On this model the jump is two tokens. The system prompt that the Claude API adds to enable tool use is 313 tokens with `tool_choice` `auto` or `none` and 315 with `any` or `tool`, given at least one tool. Claude Opus 4 and Claude Sonnet 4 have the same pair of counts. The developer should also check where the script runs, because all three models are retired with limited exceptions. Each remains on Claude Models on Google Cloud (Google managed), and Claude Opus 4.1 is also still on Bedrock. The small gap doesn't hold everywhere: Claude Opus 5 goes from 286 to 406.